An interception exemption for the Claude Enterprise MCP tunnel client names two hostnames: `elm.relay.anthropic.com` and `maple.relay.anthropic.com`. A TLS-intercepting forward proxy then leaves traffic to those hosts uninspected. Apply the exemption only to the egress addresses of the tunnel stack, not to the whole network. With that scope, inspection and Tenant Restrictions (a network-level access control) continue to cover every other machine.